**Design note: mapping a document store onto Claude API `search_result` blocks**

Our support assistant retrieves help articles and passes them to Claude through the Messages API. We want answers attributed to articles, so each retrieved record becomes a `search_result` block. This note fixes how record data fills the block's fields.

| Field | Required | Our value |
| --- | --- | --- |
| `type` | Yes | The constant `"search_result"` |
| `source` | Yes | The record's identifier |
| `title` | Yes | The article's descriptive headline |
| `content` | Yes | An array of text blocks with the article text |
| `citations` | No | `{"enabled": true}` |
| `cache_control` | No | `{"type": "ephemeral"}` when we want cache control on the block |

**Identifiers.** Many articles have no public address. Since `source` can be a URL or any other stable string, we use internal IDs in the `kb://` form.

**Media.** Articles contain diagrams, but the `content` array cannot hold images or other media. The converter emits only items of type `"text"` and drops any whose text is empty.

**Cache control.** The optional `cache_control` object holds cache control settings and sits on the block itself, alongside `citations`.

```json
{
  "type": "search_result",
  "source": "kb://article-1234",
  "title": "Troubleshooting Guide",
  "content": [
    {"type": "text", "text": "If you encounter timeout errors, first check the configuration settings."}
  ],
  "citations": {"enabled": true},
  "cache_control": {"type": "ephemeral"}
}
```

**Output format.** An earlier proposal had Claude reply with only JSON for easier rendering. We rejected it for this assistant, because a JSON-only prompt might come back with few or no citations, and attribution is the reason we use these blocks.